**What the MCP Server Card Working Group Was Chartered to Do**

The Model Context Protocol (MCP) community has a Working Group devoted to the question of how MCP servers get found. The Server Card Working Group, whose initial charter was recorded on 2026-03-26, has the mission of defining mechanisms that make MCP servers easier to discover and use through common discovery mechanisms. Its mission has a second part: giving guidance on how this work fits into the broader AI standardization efforts around discovery.

The concrete assignment comes down to three definitions. The group is to settle what constitutes an MCP Server Card, which standardized document format a Server Card must follow, and how a client discovers the Server Card for a given server. These can be read as three questions that an implementer would ask in order: what is this thing, what does the document look like, and where does my client find it?

Several kinds of in-scope work answer those questions:

- **Specification work** takes the form of SEPs (proposals for the MCP specification) or extensions that define the Server Card and the specific format of its document.
- **Discovery mechanism work** specifies how a Server Card document is discovered. A well-known URL and resource-based discovery are named as examples, and the list is left open.
- **Documentation work** produces specification sections and guidance for both sides of the exchange: authoring Server Cards and consuming them.

A server author who wants to publish a card and a client developer who wants to read one therefore both fall within the audience of the group's documentation. The charter assigns these tasks to the group; it does not itself contain the format or choose the discovery method.